Suppose a developer wants to rename a function that appears in several places in a project. The job involves finding the files that mention the function, looking at their contents and changing the text. Claude can handle all three parts from the terminal because it is able to search, read and edit project files. In Claude Code, Anthropic's terminal-based coding assistant, these tools are known as file operations.